Thirty accounting add-ons live in one collection at a bookkeeping service, and the developer's script loops over them to apply identical access one at a time. He wonders whether the collection itself can carry a baseline.

It can. In the Plugins API for Claude Enterprise organizations, the collection is a plugin marketplace, and an installation setting controls who can use a plugin. One call sets the default installation setting for a marketplace's plugins.

```http
GET  /v1/organizations/plugin_marketplaces
GET  /v1/organizations/plugin_marketplaces/{marketplace_id}
POST /v1/organizations/plugin_marketplaces/{marketplace_id}
```

He starts with the first call to find the marketplace's ID. The second looks up that one marketplace, and the third sets the default. His Enterprise Admin API key uses `read:plugins` for the two `GET` calls and `write:plugins` for the `POST`. The marketplace has to exist already, because marketplaces are created in claude.ai and not through this API.